# Specification: getting past a blocking scan during pipeline setup

**Scope.** This procedure applies while a release pipeline for the Claude Platform Plugins API is first being set up and the content scan of the wanted version blocks it. A scan blocks when its result is anything other than `pass` or `warn`, or when it is still `processing` at the operator's own time limit.

**Terms.** The *served version* is the one members get. A *pinned* plugin serves a different version only when someone chooses it. The *target* is the version you want served.

**Risk.** Setup is the exposed stage: the plugin may not be pinned yet, and then an upload can cost members the plugin. At a new build the plugin is pinned, so members keep the served version in the meantime.

**Procedure (pseudocode).**

```text
if another stored version has the wanted content:
    target = that version; check its scan
else if plugin is not pinned and the scan does not withhold its served version:
    complete setup with the served version
    upload the new version through the steps for each new build
else:
    upload a new version
    target = that version; check its scan
```

**Rules.**

1. Take the first branch that fits. A fresh upload during setup is the last of the three.
2. The version moved to becomes the target, and the step **Check the scan of the version you want served** is repeated for it in the first and third branches.
3. Moving is allowed while the original scan is `processing`, but never by uploading the same files.
4. When a newly uploaded version gets the same result and the files have nothing more to change, stop uploading and contact support.